`shared.t1` through `tN` are the keys of `differentiation.json` that hold the core problem set in the math mapping of Anthropic's `k12-lesson-differentiation` skill. All tiers share this set, and every key stores exactly one task. A task is faceted, meaning it has one part for the teacher and another for the student:

```
{teacher: "the difficulty and what to watch for, as a plain sentence", student: <the problem>}
```